The connect form for the Claude Tag Datadog connector has the same three fields whichever site entry is selected. "Claude's API key" takes the API key from Datadog. "Claude's application key" takes the Datadog Application key; it is optional in the form, but add it so Claude can read metrics, monitors, and dashboards. "Allowed websites" is preset to the entry's API host, for example `api.datadoghq.com` for the plain Datadog entry.